### Vendor bank details in a tool's input

"Hi all, first agent project! My `pay_invoice` tool on the Claude Messages API takes the vendor's payee details as a string that Claude fills in from the invoice. I'm adding async tools so slow lookups come back later. Any reason to change the input?"

Yes, change it. In an application with async tools (slow calls answered with `status: "running"`, results sent later), a payee, address or URL for a risky step shouldn't be used straight from Claude's tool call. You have two options. The tool can take an ID, such as a vendor ID, and your code looks up the payee in your own records. Alternatively, your code checks the value that Claude sent against a list that you keep.